`anthropic-efs-review-expiry` is the lifecycle rule for review files (cases, summaries, notices and your responses) in a customer-held Amazon S3 bucket built by the Enterprise Frontier Safeguards (EFS) Terraform file. Its filter is the prefix `review-`, so it catches every object whose name starts that way.

```hcl
expiration {
  days = var.review_expiry_days
}
noncurrent_version_expiration {
  noncurrent_days = var.review_expiry_days
}
```

Summaries under `review-summaries/` also fall under a second rule, which uses `transcripts_expiry_days` and keeps noncurrent versions 3 days, the same limits that govern `transcripts/`. A summary therefore follows the shorter of the two limits.